**Why M3 operation times may be shown but not costed**

Setup and run times can appear in Claude for Manufacturing output with the unit unconfirmed and no cost attached. That happens when the plant has not yet had its time unit recorded, in which case the skills pass the figures along exactly as read. No default is applied, since the unit is a question for onboarding. According to the plugin's ERP connector file, the reason is that Infor M3 sets the unit separately for each work center.